Priya runs operations for a furniture retailer. Her company's orders and inventory sit in a database, and she wants to ask questions of that data in conversation with Claude, then turn the answers into something her team can check each week.

Motley AI, a plugin listed in the Claude marketplace, addresses this goal. It lets users query their business data through a semantic layer, meaning a set of shared metric definitions that sits over the database. It also lets them build dashboards, reports and automations from live data.

Priya would add the plugin from its listing with the "Add to Claude" link. She needs a Motley account, and she can either connect her own database or try Motley with demo data first.